A recipe app suggests ingredient substitutions while a cook waits. Its Go developer set a five-minute deadline and found that one slow attempt can consume most of it, leaving little time for another try.

The Anthropic Go SDK offers two separate controls. A timeout on the context bounds the whole call, retries included, and its clock does not restart when the SDK retries. The option `option.WithRequestTimeout()` sets a per-retry timeout, which bounds each individual attempt. Combined, they give every attempt 20 seconds inside an overall budget of 5 minutes:

```go
ctx, cancel := context.WithTimeout(context.Background(), 5*time.Minute)
defer cancel()

message, err := client.Messages.New(
	ctx,
	anthropic.MessageNewParams{
		MaxTokens: 1024,
		Messages: []anthropic.MessageParam{
			anthropic.NewUserMessage(anthropic.NewTextBlock("What can replace buttermilk?")),
		},
		Model: anthropic.ModelClaudeOpus5_6,
	},
	option.WithRequestTimeout(20*time.Second),
)
```

With only the context deadline in place, all attempts draw on the same five minutes.